A backend developer has finished building a NetworkX graph from company documents and now wants to ask it questions in plain English, and to see whether the graph improves the answers. The Claude Cookbook knowledge graph guide does this in Python by serializing a relevant subgraph as triples (subject, predicate, object) and letting `claude-sonnet-5-5` reason over the text. Each edge of the subgraph `sub` becomes one line:

```python
lines = [f"({s}) --[{d['predicate']}]--> ({t})" for s, t, d in sub.edges(data=True)]
```

Those lines go inside `<graph>` tags in a prompt that begins "Answer using only the knowledge graph below. Cite the specific edges that support your answer." For comparison, the guide first asks the same question with no graph context, then repeats it with the serialized subgraph. The developer can run both calls through `client.messages.create` and compare the two answers.